Final touches on a design can be made without spending any tokens, provided the user makes them by hand rather than through a prompt. Anthropic product designer Nate Parrott prefers this for a second reason too: in his view, small decisions such as alignment and sizing are better judged by eye. The manual actions available are changing colors, resizing, editing text, deleting, and rearranging. Together they are the direct editing tools of Claude Design, Anthropic's beta visual product, as Parrott described them in July 2026.